**Q: I'm new to Claude Tag and inherited a Bundle from a teammate. How can I find out where in Slack it's attached?**

List Bundle Targets, in Anthropic's beta Organization API, answers that. A Bundle Target represents a Bundle's attachment to a Slack channel or a Slack workspace, and this call lists the channels and workspaces that the Bundle is attached to:

```http
GET /v1/organizations/claude_tag/bundles/{bundle_id}/targets
```

Results come back newest first by `created_at`. The list covers only channels and workspaces that your organization owns. If the Bundle is attached to anything else, it has no Bundle Target for that attachment, so the attachment does not appear in the response.